A data analyst at a regional health plan wants to know whether any billing provider has been sanctioned or terminated by a state Medicaid program, and she dreads collecting dozens of separate lists by hand.

The fraud-detection skill in Anthropic's `anthropics/healthcare` repository, which runs deterministic detectors over claims, gets these state exclusion lists for detector D3 from OpenSanctions. OpenSanctions aggregates about 30 state Medicaid sanction and termination lists into one normalized feed, with one file per state:

```
https://data.opensanctions.org/datasets/latest/us_<st>_med_exclusions/targets.simple.csv
```

The source is declared with `kind: "opensanctions-medicaid"`. That kind iterates over `states[]` and unions the results into a single table, `state_medicaid_exclusions`, so she has one table to work with. The feed's license is CC-BY-NC, meaning non-commercial use. For production, the skill's REFERENCE-DATA.md says to take the underlying lists directly from the states.